Two symptoms in Claude Code point to an outdated install: the Enterprise organization default model is ignored, or other enabled models vanish from the picker in the CLI and VS Code extension after an admin sets a specific default. The first affects any CLI release before 2.1.199, and the second was a bug in 2.1.196, 2.1.197 and 2.1.198. The remedy for either is to update the Claude Code CLI to 2.1.199 or a later version.